What a prospect holds, which data has problems, and where each figure originated are three things an analyst team gets in one internal document. They correspond to the headings "1. Per-Account Line Items", "2. Data Quality Flags" and "3. Inferred vs. Read". Those three sections make up the body of the analyst handoff template, which ships with the prospect-intake skill in Claude for Financial Advisors, a plugin from Anthropic.